**Briefing: Get Connector Usage in the Claude API**

Get Connector Usage is an organization analytics endpoint in the Claude API. Anthropic documents it on the Connectors page of the API reference, at https://platform.claude.com/docs/en/api/organization/analytics/connectors.

The HTTP method is GET, and the full request line is:

```
GET /v1/organizations/analytics/connectors
```

Three properties describe what the endpoint returns.

- **Breakdown.** Usage is reported per connector, so the figures are separated by connector.
- **Time span.** The usage covers a given day. The day is the unit of time that a call to Get Connector Usage asks about.
- **Delivery.** Results use cursor-based pagination. Pagination, in general, means that a result set is handed over in pages, and a cursor is a marker of position in the results that a client uses to continue from where the previous page ended.

The path and the documentation address differ by one letter. The endpoint path uses the plural `organizations`, followed by `analytics` and `connectors`, while the address of the reference page uses the singular `organization`. A request should copy the plural form shown in the request line above.